**We're an API organization, and I was told I can't make an environment private to one account through Terraform. True?**

That is true. The `scope` argument of `anthropic_beta_environment`, a resource of the Anthropic Terraform provider, sets the visibility of the environment and has two available values. With "organization", the environment is visible to all accounts. With "account", visibility is restricted to the owning account only. API organizations support only "organization", and "account" is rejected.

```terraform
resource "anthropic_beta_environment" "example_beta_environment" {
  name  = "python-data-analysis"
  scope = "organization"
}
```

The argument is optional. If you do not specify it, the default is based on the organization type.